**Where an API key goes out in `x-api-key` after the `2026-10-21` upgrade**

An API key that leaves in `x-api-key` after an upgrade to the Anthropic SDK releases for Claude API version `2026-10-21` is normal for one family of clients. The standard clients switch to `Authorization: Bearer <key>`, but the Foundry clients do not. In Java that is the `FoundryBackend` builder, in Ruby `Anthropic::FoundryClient`, in PHP `Anthropic\Foundry\Client`, and in Python `AnthropicFoundry`. C# uses `AnthropicFoundryApiKeyCredentials` and TypeScript the `@anthropic-ai/foundry-sdk` package. Go takes the key from `foundry.ClientConfig` or the `ANTHROPIC_FOUNDRY_API_KEY` environment variable.